**Taking a tool away during a live conversation**

When a courier partner's service goes offline, a logistics dispatcher's code simply leaves the "schedule pickup" function out of the next request. On Claude Sonnet 5.6, the assistant sometimes goes on trying to schedule pickups in chats that were already open.

Omitting an entry from `tools` in the middle of a conversation is the wrong mechanism for this model. It counts as an edit to earlier turns, and such edits return errors by default on Claude Sonnet 5.6. Even where no error comes back, Claude Sonnet 5.6 might keep calling the tool that was dropped.

The Messages API has a dedicated way to do this: a `tool_removal` block, which is in beta. The dispatcher should use that block to withdraw the pickup tool when the outage starts, instead of trimming the tool list.